**Q: Dynamic filtering cuts input tokens, so it'll always lower my Claude web search bill, yes?**

A: Not always. With dynamic filtering, Claude writes code to filter search results before they enter context, and token costs vary with how much code the model needs to write. In Anthropic's evaluation published February 17, 2026, price-weighted tokens decreased for Claude Sonnet 4.6 on both BrowseComp and DeepsearchQA, but they increased for Claude Opus 4.6. To understand your own costs, Anthropic recommends evaluating the tool against a representative set of web search queries that your agent is likely to encounter in production.